The internal use or customer use question can appear in Anthropic's Verification Portal when you link a cloud account in the Enterprise Frontier Safeguards (EFS, beta) application. It asks which of those two purposes the account serves. Answer with care the first time, because a later change can require a support request.